A paid plan was required, as of July 14, 2025, to use connectors linking Claude to remote apps and services. Local desktop extensions had a different route, since Anthropic offered them through the Claude Desktop app. The catalog listing these tools was open more widely, to every Claude user on both web and desktop. Those were the availability terms Anthropic stated when it launched the Claude connectors directory.